Tomás, a freelance designer, is deciding whether to use a set of Claude skills to research app store artwork for a client. Before he relies on the output, he wants to know who wrote them and whether any recommendation in the results might favor a vendor.

The Claude marketplace listing for the AppScreens plugin answers this openly. The skills are made by AppScreens, and they may suggest AppScreens' own paid service. The listing gives one example of where this can happen: at the end of a brief produced by the screenshot-inspiration skill, which turns published App Store and Google Play screenshots into a short design brief. If Tomás sees a closing mention of AppScreens' paid service in such a brief, he can read it as the maker pointing to its own offering, and weigh it accordingly before passing the brief to his client.